**Q: Which tool types does the Claude API's token-counting tool type cover? A full list would help.**

`MessageCountTokensTool` in the Claude Messages API is a union of 22 tool types:

- The custom `Tool` and `ToolBash20250124`.
- Four code execution versions: `CodeExecutionTool20250522`, `CodeExecutionTool20250825`, `CodeExecutionTool20260120` and `CodeExecutionTool20260521`.
- `BrowserToolset20260801`, `ComputerToolset20260801` and `MemoryTool20250818`.
- Three text editor versions: `ToolTextEditor20250124`, `ToolTextEditor20250429` and `ToolTextEditor20250728`.
- Three web search versions: `WebSearchTool20250305`, `WebSearchTool20260209` and `WebSearchTool20260318`.
- Four web fetch versions: `WebFetchTool20250910`, `WebFetchTool20260209`, `WebFetchTool20260309` and `WebFetchTool20260318`.
- Two tool search types: `ToolSearchToolBM25_20251119` and `ToolSearchToolRegex20251119`.
- `WaitTool20261101`.

Web fetch and code execution have the most versions in the union, with four each.